**Where can a shell command from Claude save a temporary file?**

A shell command that Claude runs inside Claude Code's sandbox can put scratch files in the temporary folder at `$TMPDIR`. It can also write to your working directories and to some other folders, and that is the full extent of its write access until you adjust the sandbox settings. These defaults belong to Bash sandboxing, the Claude Code feature in which your operating system limits file writes and network access for shell commands.